# Questions from a chat-terminal project on the Anthropic Rust SDK

The Anthropic Rust SDK is an async client for the Claude API. It is in beta, and minor releases before version 1.0 can include breaking changes. These questions came up while building a terminal chat program with it.

**How does text appear on screen before the reply is complete?**

Call `create_stream()` in place of `create()`. It returns events as they arrive. A `while let` loop over `try_next()` takes them one by one, and `text_delta()` gives the new piece of text when an event carries one.

```rust
let mut stream = client.messages().create_stream(params).accumulate().await?;
while let Some(event) = stream.try_next().await? {
    if let Some(text) = event.text_delta() {
        print!("{text}");
    }
}
let message = stream.final_message().await?;
println!("\n{} output tokens", message.usage.output_tokens);
```

**Does the program have to glue the pieces together itself?**

No. The `accumulate()` call tells the SDK to build the whole message while the events go by. Its position matters: it sits after `create_stream(params)` and before `.await`. Once the loop ends, `final_message()` hands over the assembled message.

**Where does the token count for the status line come from?**

It is a field of the finished message, `message.usage.output_tokens`, so the program reads it after `final_message()` returns.

**What happens when the user wants to stop a reply halfway?**

The program drops the stream, and that cancels it. In practice the code leaves the loop and either lets `stream` go out of scope or calls Rust's `drop(stream)`.

**Is dropping special to streams?**

It is not. Any request that hasn't finished, including a plain `client.messages().create(params)` call, is cancelled by dropping it.